Every turn of an existing Claude Managed Agents (beta) session opens with three `mcp_connection_failed_error` reports, one for each of the agent's three Model Context Protocol (MCP) servers, and the session goes on working without any MCP tools. That pattern is what an existing session shows after an organization admin has turned off the MCP connector in the Claude Console. The explanation cannot apply on Amazon Bedrock, where the setting is unavailable.